**Q: I keep seeing "RAG" mentioned in discussions about Claude. What is it, in plain terms?**

RAG stands for Retrieval Augmented Generation. It is a technique for working with large documents when you use Claude. Suppose you have an 800-page financial report and a question about it. One way to get an answer is to cram the entire report into a single prompt. RAG takes a different route: for each question, your application finds the sections of the report that are most relevant and includes only those in the prompt that it sends to Claude. A different question leads to a different selection of sections, so Claude sees the material that bears on what was asked rather than all 800 pages.